**Q: I thought Claude would generate the vectors in the cookbook's tool search example. If it doesn't, what does, and do I have to fetch it by hand?**

A separate model produces them. The Claude Cookbook recipe "Tool search with embeddings" loads its embedding model through the Python sentence-transformers package:

```python
from sentence_transformers import SentenceTransformer

embedding_model = SentenceTransformer("sentence-transformers/all-MiniLM-L6-v2")
```

all-MiniLM-L6-v2 is a lightweight model with 384-dimensional embeddings, meaning each piece of text is represented as a vector of 384 numbers. No manual download step is needed, because the model is downloaded from HuggingFace on first use. The Claude model in the recipe, `claude-sonnet-5-5`, is configured on its own in the `MODEL` constant.